**Q: We've already done some privacy work on this vendor with the privacy-legal plugin. Does the DPA review start from scratch, or will it look at that first?**

It is told to look first. Before reviewing a Data Processing Agreement (DPA), the dpa-review skill in anthropics/claude-for-legal has Claude scan the outputs folder, whose path is in the `## Outputs` section of the plugin's CLAUDE.md, for work on the same counterparty or processing activity. It looks for three things: `use-case-triage` results, whose risk rating and conditions the review should honor or explicitly depart from; `pia-generation` outputs, since a PIA may have flagged risk mitigations the DPA needs to implement; and earlier `dpa-review` outputs for that counterparty.